**Shadow mode for Inference hooks**

**Shadow mode** is the third option in the **Mode** dropdown under **Failure handling** in Claude Enterprise Inference hooks. Despite its place in that menu, it is a rollout tool and not a failure policy. When it is selected and **Enforce verdicts** is on, the organization's AI security server receives whatever was chosen for checking and returns allow or deny verdicts. A deny has no blocking effect in this state.